The competitive-analysis skill, part of the Market Researcher agent plugin in Anthropic's financial-services repository on GitHub, closes with a quality checklist. Claude is told to work through it before finishing a competitive landscape deck. The checklist is grouped under four headings: prompt fidelity, data consistency, layout and content. Prompt fidelity compares the deck with the user's request, data consistency compares its numbers with the source files and across slides, layout covers fit and overlap, and content covers citations, fiscal periods, titles and charts.